Re-grading, or scoring the same eval outputs again after checking the grader, can change the story of a Claude app's results. In one measured case it reduced a claimed +9-point win to +3. A faulty grader can also be behind a persistent failure, so a case that fails in every round calls for a grader audit before prompt content is reworked for that case.